What to work around, a time range or a single session, depends on which Compliance API local session call was blocked. A blocked listing can be restarted later with no `page` parameter, or shrunk by `created_at` until it goes through, leaving the omitted range for a separate export on another run. A blocked retrieve or messages call affects one session ID: pass over it, finish everything else, and come back on a later run. Both are forms of the retention overrides 503, whose text reads `for this page` on the list endpoint and `for this session` on the other two.